Payroll figures fail to come through on the morning a dental-supply distributor's office manager needs her operating report. She wonders what will appear on the labor line: a guess, last month's number, or a blank.

None of the three should appear under the report-builder skill in Anthropic's Small Business plugin. Its gotchas file tells Claude to mark a missing figure "n/a" and give the reason:

```
Labor — n/a (QuickBooks payroll accounts unavailable this run)
```

The accompanying rule is absolute: "Never estimate, never round toward a guess, never carry last period's figure forward silently." The file treats a made-up figure as the skill's most serious failure, because owners act on reports and forward them, and a reasonable-looking invention can survive several hands before anyone catches it.